Requests with a schema are an exception to refusal fallback on Claude Platform. Fallback normally sends a request to another model after a safety classifier declines it. A request that carries a schema, as with structured outputs and strict tool use, can receive a refusal with no fallback attempt. Code that sends such requests still needs to check for a `stop_reason` of `refusal`, even when fallback is configured.